A status report at Ingrid's company shows the word `suspended` next to the EU region's encryption key for Claude on Google Cloud's Agent Platform. She administers the Google Cloud project and starts searching Cloud KMS for a mistake of her own.

The status points elsewhere. In the Claude API's beta Google-managed project data controls, a region's `cmek` (customer-managed encryption key) status of `suspended` means that Anthropic has withdrawn or paused its approval of customer-managed keys for this project. As a result, the region does not apply the control. This differs from `failed`, where the region stopped retrying validation before the configured key passed.

Ingrid confirms the value under the `eu` entry of `cmek.status` with this call:

```http
GET /v1/organizations/providers/google/projects/123456789012/data_controls
anthropic-beta: google-managed-data-controls-2026-09-01
```